Lucia's proxy machine is up, and her Linux VMs already hold its certificates. What she lacks is a way to tell the Claude Code process on each VM where the proxy lives and which certificate files to use.

The example `claude-runner.service` systemd unit for a Claude Code self-hosted runner does this with four environment lines, for use with the self-hosted Agent Proxy (public beta):

```ini
Environment=SELF_HOSTED_RUNNER_AGENT_PROXY_URL=https://<proxy-host>:8443
Environment=NODE_EXTRA_CA_CERTS=/etc/ssl/agent-proxy-cas.pem
Environment=SSL_CERT_FILE=/etc/ssl/certs/ca-certificates.crt
Environment=REQUESTS_CA_BUNDLE=/etc/ssl/certs/ca-certificates.crt
```

`SELF_HOSTED_RUNNER_AGENT_PROXY_URL` points the runner at the proxy, so Lucia replaces `<proxy-host>` with her proxy's host name. The certificate paths differ: `NODE_EXTRA_CA_CERTS` names the file created when the proxy's certificate authorities were added, while `SSL_CERT_FILE` and `REQUESTS_CA_BUNDLE` both name `/etc/ssl/certs/ca-certificates.crt`. The example targets Debian or Ubuntu on x86-64, and the host name also needs a hosts entry added at first boot.